# Reference: host control calls added or changed in Claude Agent SDK for TypeScript 0.3.323 and 0.3.325

A host is the application that starts and manages agent sessions through the SDK. These calls let it organize sessions, change them while they run and inspect policy.

| Need | API | Release | Behavior |
|---|---|---|---|
| Archive a session | `archiveSession()` | 0.3.325 | Added together with the `archived` field |
| Bring it back | `unarchiveSession()` | 0.3.325 | Takes a session out of the archive |
| Reload plugins only when the session is free | `refuseIfBusy` on `Query.reloadPlugins()` | 0.3.325 | The reload is refused while the session is busy |
| Apply settings | `applyFlagSettings()` | Changed in 0.3.325 | Rejects when a value would make Claude Code discard its settings layer |
| See which models are blocked | `matchDeniedModels()` | 0.3.323, alpha | Evaluates a `deniedModels` list by Claude Code's own entry rules |
| Detect missing machine policy | `machinePolicy.didNotLoad` | 0.3.323, alpha | Part of the `resolveSettings()` result |

The `archived` field appears on the sessions that both `listSessions()` and `getSessionInfo()` return, so either call shows a session's state.

A rejected `applyFlagSettings()` call has no partial effect. It applies none of its values, and whatever earlier calls set remains in place. The host can correct the value and call again without repeating those earlier calls.

`machinePolicy.didNotLoad` does not prove that a policy exists. It tells the host that a machine policy source may be there and that it did not load.